Giving developers production-ready Claude API code in the tools they already use was the purpose behind a bundling announcement from Anthropic. Four partners were named in it: CodeRabbit, JetBrains, Resolve AI, and Warp. What each of them was bundling was the claude-api skill, which holds practical knowledge about writing code against the Claude API, such as when to apply prompt caching.